Paid API customers cannot have selected data removed on demand, since ad hoc deletion is unsupported for them. That leaves a natural follow-up question: how is data kept once it has gone through the Anthropic API? Anthropic answers the deletion question by pointing these customers to a separate resource, its published description of data retention practices.